When a paper's raw data isn't available, its analyses can't be rerun, but certain patterns still justify skepticism. Numbers that are suspiciously round, inconsistencies in the methods, or a statistical approach that doesn't fit the study design are all worth a closer look. A user can learn these warning signs from Claude in Claude.ai by asking, "What patterns suggest I should be skeptical, even when I can't verify the raw data?"